An application that sends adaptive thinking to every Claude model it calls through the Messages API needs an exception for two of them, which answer `thinking: {"type": "adaptive"}` with a 400 error. Those two think only when given the type `"enabled"` together with `budget_tokens`, the token budget that extended thinking requires. They don't think when the field is absent or when the type is `"disabled"`. The models in question are Claude Haiku 4.5 and Claude Opus 4.5.